`BetaFederationRuleMatch`, the Claude API object that decides whether an incoming JWT (JSON Web Token) qualifies for a federation rule, has a minimum requirement. It must include at least one of `subject_prefix`, `claims` or `condition`. A wildcard-only `subject_prefix` such as `*` does not count. Setting `audience` alone is not sufficient, and neither is an `iss` entry in `claims` that equals the issuer's own `issuer_url`, which narrows nothing.